**Briefing: how Airtree governs its use of Claude Cowork**

*Subject.* Airtree, a venture capital firm with $2 billion in funds under management, handles sensitive information across the investment lifecycle. Anthropic asked Partner Jackie Vullinghs how Claude Cowork, a product that lets Claude work with local files and complete tasks autonomously, fits within those requirements. The controls below are Airtree's own, as Vullinghs described them.

*Principle.* Vullinghs said the firm needs to be deliberate and transparent about how AI is used in its workflows, especially when handling sensitive information. Key to this, in Vullinghs's words, is "ensuring the people whose information we hold know there's always a human in the loop when it counts."

*Before use.* Airtree's IT Security, Risk and Compliance managers carried out an initial assessment of Cowork before the firm used it.

*For each user.* Everyone who uses Cowork at Airtree completes training on responsible AI use.

*For each output.* A human must verify and review all content generated by Cowork before that content is used for decision-making or published. The rule covers internal decisions as well as publication.

*On a continuing basis.* Two measures run over time. Airtree maintains a record of usage for accountability, and its IT and Security Manager provides ongoing guidance so that the firm meets its obligations to protect sensitive data.

*Who is responsible.* The up-front assessment belonged to the IT Security, Risk and Compliance managers, the continuing guidance comes from the IT and Security Manager, and verification of generated content falls to a human reviewer.